Bug reports at a mobile app agency are triaged by an agent built on Claude Managed Agents. Each client project has its own API key, and the developer keeps a hand-written lookup table to remember which project each agent run was started under.

The Claude API can supply that record. The `anthropic-workspace-id` response header, which holds the ID of the workspace that the credential resolved to, is not limited to the Messages API. The accessors that read it there also read it from other endpoints, the Claude Managed Agents APIs among them. In the Python SDK, the Messages version looks like this:

```python
import anthropic

client = anthropic.Anthropic()

response = client.messages.with_raw_response.create(
    model="claude-opus-5-6",
    max_tokens=1024,
    messages=[{"role": "user", "content": "Hello, Claude"}],
)
print(response.headers.get("anthropic-workspace-id"))
```

Reading the same header from the response that creates a session records which workspace the session belongs to, so the developer saves it beside each run.